**I've built dashboards for years and want to pair them with the finance plugin in Anthropic's knowledge-work-plugins repository. Does it bundle a server for a business intelligence tool?**

It does not. The finance plugin has a category for these tools, named Analytics / BI, and plugin files refer to it by the placeholder `~~analytics`, a label for whichever tool the user connects in that category. The plugin includes no server for it, and the stated reason is that there are "no supported MCP servers yet". Tableau, Looker and Power BI are the three products listed as other options. Analytics / BI is one of two categories in this position, and the other is ERP / Accounting (`~~erp`), which carries the same note.